**Q: What can a frontier model actually automate when it comes to patching and dependency upgrades?**

Under the heading "AI upgrade automation," Anthropic's article "Preparing your security program for AI-accelerated offense" describes three uses. First, it says frontier models are increasingly capable of generating patches to include alongside vulnerability reports. Second, the model can directly test a patch to confirm that the exploit path is closed, on the condition that the report is clear and thorough, maybe even with a proof-of-concept. Third, the model can automate the process of accepting an upstream patch, validating that the upgrade doesn't break tests or internal systems.